A Claude Cowork user who wants to talk instead of type can have speech converted into prompt text through dictation, but cannot hold a two-way spoken conversation in Cowork. Spoken back-and-forth is possible in the new Claude experience, where it works in every conversation, even one in which Claude is busy with a task. The feature present in the new Claude experience and absent from Cowork is voice mode.